The beta header `agent-memory-2026-07-22` took sorting out of the client's hands when it was added on July 2, 2026. It applied to listing memories in a Claude Managed Agents memory store:

```http
GET /v1/memory_stores/{memory_store_id}/memories
```

With the header, results came back in a stable order defined by the server, and the `order_by` and `order` parameters were ignored. Paging was affected as well. A page cursor issued without the header is not valid with it, so a client adopting the header restarts from the first page.